Sorting refused tool calls by cause in Claude Managed Agents starts with the event's `evaluation` object. If the object is missing from a denied call, the agent asked for a tool that is not enabled in its session. If the object has the type `auto`, the server evaluated the call, and the nested `reason_code` separates the remaining two causes: `high_risk` for a call assessed as high-risk, and `indeterminate` for a call that got no determination and was not held for approval. All three causes share the top-level value `evaluated_permission: "deny"`.